Your cloud provider's audit log records Anthropic's calls to a customer-managed encryption key (CMEK) that is attached to a Claude Platform workspace. The calls show up once the key takes effect. For a Google Cloud KMS key, Cloud Logging records Anthropic's use of the key when Cloud KMS Data Access audit logs (Data Read and Data Write) are on. Those logs are off by default.